**I've shipped plenty of iOS apps, so let me check my reading. In the Zoom plugin's iOS Meeting SDK architecture, the SDK adapter layer is just where the MobileRTC services get wrapped, right?**

Yes. The iOS architecture guide in the Zoom plugin's Meeting SDK skill defines the SDK adapter layer as MobileRTC service wrappers, and it lists nothing else for that layer. Other responsibilities sit elsewhere in the four-layer model: the state machine and delegate fan-out belong to the meeting orchestration layer, UIKit or SwiftUI code belongs to the app layer, and signatures and tokens belong to a backend service. The Zoom plugin is a partner-built Claude plugin in Anthropic's knowledge-work-plugins repository for planning, building and debugging Zoom integrations.